**Linked billing as a feature you build into a product**

Linked billing, in beta on the Claude API, moves the cost of Claude API requests from a developer to a customer's Claude organization. The developer builds it into a product through an OAuth app. The customer approves that app one time, and the approval produces a connection joining the customer's organization to one of the developer's user profiles, which are the developer's own records for customers. The product saves the connection and can then bill requests to that organization.